Creating a personal or service account key changes nothing for a running integration until the code actually picks it up. Each place that supplies the legacy workspace key to the Claude API has to receive the new value, and most often that place is a secrets manager entry or the `ANTHROPIC_API_KEY` environment variable, which the SDK and the CLI read. On Claude Platform this is the deploy step, and it comes before the old key is disabled and deleted.